**Q: What is an MCP tunnel on Claude Platform for? I keep seeing the name and can't tell what it connects to what.**

It links a Claude Platform workspace to Model Context Protocol (MCP) servers that you run privately. With a tunnel in place, Claude Managed Agents or the Messages API can call MCP servers that sit inside your own network. Suppose your team runs an MCP server for searching internal engineering docs on a private subnet. An agent in your workspace, or a Messages API request, reaches that server through the tunnel. The feature is a research preview on the Claude API, so you have to request access first, and Anthropic provides it "as-is".